`scope`, `nonce` and `request_uri` are the three authorization request parameters with their own rules in signing in with Claude (beta).

- `scope` is required. It holds one or more sign-in scopes, such as `openid email`, and must include `openid` for an ID token to be issued.
- `nonce` is recommended. It is a random value of up to 512 characters that `auth.claude.com` returns in the ID token, and an app that sends one has to check it.
- `request_uri` is sent only after a pushed authorization request (PAR), with the value that the PAR endpoint returned.